Event planners query convention center brochures through a venue comparison tool, and each answer needs a footnote with a short excerpt and the pages it came from. The developer's first draft printed both page values as an inclusive range.

PDF citations from the Claude API's citations feature have the type `page_location`:

```json
{
  "type": "page_location",
  "cited_text": "The exact text being cited",
  "document_index": 0,
  "document_title": "Document Title",
  "start_page_number": 1,
  "end_page_number": 2
}
```

Pages are counted from 1, and `end_page_number` is exclusive. The citation above covers page 1 alone, and values of 4 and 6 would cover pages 4 and 5. The footnote's last page is therefore `end_page_number` minus 1. The excerpt comes from `cited_text`, which isn't counted toward output tokens, and `document_title` names the brochure. Only PDFs with extractable text can be cited.